Binti, a technology company that serves child welfare agencies, uses Claude to power three core features of its platform. They are Binti Form and Case Note Completion, Chat with Binti AI, and Binti Translate. Anthropic's customer case study says the features reduce administrative burden, help social workers make more informed decisions, and ensure that workers are able to support all families.